Daniel is building a web portal that runs Claude Code headlessly in the background. Sometimes the agent needs to ask the user a question, but nobody is sitting at a terminal to reply. He wants the question to appear in his portal and the answer to flow back.

Since Claude Code 2.1.85, a PreToolUse hook, which runs before a tool call, can satisfy `AskUserQuestion` itself. The hook returns two things together: `updatedInput` and `permissionDecision: "allow"`. Returning `updatedInput` alongside that allow decision is what fulfils the question.

This change enables headless integrations that collect answers through their own UI. In Daniel's design, his hook intercepts the `AskUserQuestion` call, the portal gathers the user's reply, and the hook returns `updatedInput` with `permissionDecision: "allow"`.